The `archive` operation on a memory store in Claude Managed Agents (public beta) is one-way, because there is no unarchive. Once archived, the store, a workspace-scoped collection of cross-session text documents, can't be attached to new sessions and can't be updated. Its memories can't be created or updated either. Sessions that already had the store attached keep the attachment, but the store rejects their new memory writes.